**Missed deliveries and bad work items in the Vercel sandbox demo**

Two failures could leave managed-agent sessions stuck in a self-hosted environment's work queue: a webhook delivery that is missed, and a work item that is bad. A missed delivery is recovered by a later one, because any delivery drains all queued work. A bad item gets logged and skipped, which keeps it from wedging the items behind it. The claude-quickstarts Vercel self-hosted sandbox demo is built this way, treating Anthropic's webhook as a wake-up signal and nothing more.